**Can individuals in Japan reclaim consumption tax on an Anthropic plan?**

*I pay for an Anthropic plan just for myself, for hobbies and studying. I read that companies get some kind of credit for the 10% tax. Do I get that too?*

No. Individual customers in Japan who use Anthropic services for personal use cannot receive input tax credits. You are responsible for the Japanese consumption tax (JCT) yourself, which is the same as with other services in Japan. The credit you read about is for corporate customers who are subject to consumption tax and use the qualified invoices issued by Anthropic. For a personal plan, the 10% JCT is added to the plan price starting April 1, 2026, and you bear that cost.